**Q: I assumed the model name is identical on every cloud, so I hardcoded `claude-opus-5-5` for our Bedrock, AWS and Google calls. Is that right?**

It matches two of the three. In Anthropic's Claude Messages API example for Amazon Bedrock, the model ID carries an `anthropic.` prefix:

```json
"model": "anthropic.claude-opus-5-5"
```

The examples for Claude Platform on AWS and for Google Cloud (Anthropic managed) use the ID without a prefix:

```json
"model": "claude-opus-5-5"
```

The prefix follows Amazon Bedrock specifically, not AWS in general. Claude Platform on AWS, reached at `aws-external-anthropic.$AWS_REGION.api.aws`, takes the unprefixed form, while Amazon Bedrock, reached at `bedrock-mantle.$AWS_REGION.api.aws`, takes the prefixed one. Make the `model` value a per-platform setting so that your Bedrock requests send `anthropic.claude-opus-5-5`.